**Must I detect a pending server tool before continuing?**

*My request offers `web_fetch` and my own `run_command`. Sometimes Claude calls both, sometimes just mine. I believed I had to check for a `server_tool_use` block first to know how to reply.*

That check isn't needed to choose the reply. In the Claude API, a turn holding only client `tool_use` blocks (calls your code runs) continues the same way as a turn that mixes them with a server tool: run your tools, then send the response back followed by a user message of `tool_result` blocks, with the same `tools`. One Python condition covers both cases, where `tool_results` has one entry per `tool_use` block:

```python
needs_results = response.stop_reason == "tool_use" and tool_results
```

What differs is the next response: if a `web_fetch` that Claude called directly was deferred, its result block comes first.